A clinical professor returning from a year away from teaching opens the law school's AI tools and looks for the separate helper she remembers for filling in court forms. She wants to know whether to put it in this semester's student handbook.

She should leave it out. In Claude for Law School Clinics, the `legal-clinic` plugin in Anthropic's GitHub repository anthropics/claude-for-legal, the `form-generation` skill is deprecated, meaning it has been retired in favor of a replacement. During the plugin's v2 rebuild it was folded into the draft skill, which lives in `skills/draft/` and handles practice-area document generation, including form population.

Her handbook should tell students to run this command, naming the kind of document they need:

```
/draft [document type]
```

As with every output of the plugin, the result is a draft for student analysis and attorney review.